Homeowners ask a deck-building helper about railing height, and each answer pulls a very long municipal PDF into Claude's context. The developer has been cutting pages down with hand-written rules that break on every new town's layout.

Dynamic filtering in the web fetch tool handles this. Claude writes and runs code that filters fetched content before it reaches the context window, keeping relevant information and discarding the rest. Token consumption drops while response quality is maintained. It needs `web_fetch_20260209` or later and a Claude 4.6 or later model or Claude Mythos Preview. In the Python SDK:

```python
response = client.messages.create(
    model="claude-opus-5-6",
    max_tokens=4096,
    messages=[{"role": "user", "content": "Find the railing height rule in https://example.com/deck-code.pdf"}],
    tools=[{"type": "web_fetch_20260318", "name": "web_fetch"}],
)
```

Filtering runs on the code execution tool, which the API enables automatically. It is also why `web_fetch_20260209` and later versions are not eligible by default for Legacy ZDR or EFS ZDR (Zero Data Retention).